`skills.store` is a self-hosted Claude Managed Agents server setting with a lasting effect on rollbacks. Once all of your servers have carried it at the same time, releases 0.18.0 and earlier refuse the database. Taking the setting out later doesn't undo this. A release that refuses the database can't be redeployed on it, so going back to 0.18.0 or earlier then means restoring a backup and losing what was written since the backup started.